MCP server names are validated when the MCP connector is used with Claude Sonnet 5.6. A name is rejected with a 400 error if it's empty, too long, or includes an unsupported character, such as the colon in `localhost:8080`. The error message spells out the limits. A short name built from ASCII letters, digits, hyphens and underscores, like `example-mcp`, works unchanged. For anything else, send Claude Sonnet 5.6 a request listing those servers to test them.